Section 10.1, Regulatory, Ethical, and Study Oversight Considerations, holds twelve subsections in the table of contents of Anthropic's clinical-trial-protocol skill (anthropics/healthcare). In order: informed consent process; study discontinuation and closure; confidentiality and privacy; future use of stored specimens and data; key roles and study governance; safety oversight; clinical monitoring; quality assurance and quality control; data handling and record keeping; protocol deviations; publication and data sharing policy; and conflict of interest policy. Section 10 then finishes with 10.2 Additional Considerations, 10.3 Abbreviations and 10.4 Protocol Amendment History.